Picking a field out of a Claude API response in a shell is a job often given to an extra program such as `jq`. Users of the `ant` CLI can skip that program, because field extraction is part of the CLI. The extraction is expressed as a GJSON transform, and the built-in query flag that carries it is `--transform`.